Oluwaseun's nightly pipeline test-checks twenty plugin marketplaces at once: twelve GitHub repositories and eight zipped directories. He figured the two kinds of check had separate allowances, yet firing them together puts him over the limit.

Validate Plugin Marketplace Repository, a Plugins API endpoint for Claude Enterprise organizations (`POST /v1/organizations/plugin_marketplaces/validate_repository`), is limited to 10 requests per minute per organization. That allowance is shared by both validation endpoints, the repository one and Validate Plugin Marketplace Archive, so repository and `.zip` checks draw on the same 10. The limit applies to the whole organization, not to one pipeline.

Each validation request also counts toward the 300 requests per minute that Plugins API `GET` requests share. Oluwaseun spreads his twenty checks over at least two minutes, keeping to 10 or fewer in any minute across both endpoints.